**With `sparsePaths` set, what ends up in the worktree? Do I lose the files at the top of the repo?**

Root-level files are still there. In Claude Code, `worktree.sparsePaths` checks out only the directories a task needs when Claude creates a worktree. Take this configuration for a monorepo:

```json
{
  "worktree": {
    "sparsePaths": [
      ".claude",
      "packages/api",
      "packages/shared"
    ]
  }
}
```

Worktrees that Claude creates with it contain `.claude/`, `packages/api/`, `packages/shared/`, and the files at the repository root. You don't need an entry for those root-level files. A package left off the list, such as `packages/web/`, is not checked out.